# General Versus Plugin-Specific Material in the command-development Skill

The command-development skill, part of the plugin-dev toolkit for Claude Code, teaches how to write slash commands. Four of its supporting files can be compared in two pairs, with one file in each pair devoted to plugins.

## The reference pair

**frontmatter-reference.md** is the complete specification of the YAML frontmatter fields, the configuration block at the top of a command file. It describes all fields with their types and defaults, says when to use each one, gives examples and best practices, and covers validation and common errors.

**plugin-features-reference.md** turns to command features that are specific to plugins. Its topics are plugin command discovery and organization, usage of the `${CLAUDE_PLUGIN_ROOT}` environment variable, three plugin command patterns (configuration, template and multi-script), integration with a plugin's agents, skills and hooks, and validation patterns with error handling.

## The example pair

Each example file contains 10 examples, but their coverage differs.

| simple-commands.md | plugin-commands.md |
|---|---|
| Code review commands | Simple plugin commands with scripts |
| Testing commands | Multi-script workflows |
| Deployment commands | Template-based generation |
| Documentation generators | Configuration-driven deployment |
| Git integration commands | Agent and skill integration |
| Analysis and research commands | Multi-component workflows |
| | Validated input commands |
| | Environment-aware commands |

The 10 in simple-commands.md are complete command examples, and the 10 in plugin-commands.md are plugin-specific. Several themes from plugin-features-reference.md reappear in plugin-commands.md: the configuration, template and multi-script patterns match its configuration-driven deployment, template-based generation and multi-script workflow examples.